A bare `async for` or `async with` fragment for Claude's Python Agent SDK is illustrative and needs a wrapper before it runs. Take a loop that asks Claude Code for a web server, with a system prompt and the `acceptEdits` permission mode. Place the body in an async function named `main`, then start that function with `asyncio.run`:

```python
import asyncio
from claude_agent_sdk import query, ClaudeAgentOptions


async def main():
    options = ClaudeAgentOptions(system_prompt="You are an expert Python developer", permission_mode="acceptEdits")
    async for message in query(prompt="Create a Python web server", options=options):
        print(message)


asyncio.run(main())
```